Late in the year, a tax preparer wants to find which of a client's token purchases are now worth less than they cost, purchase by purchase.

The tres-report-advisor catalog in the TRES Finance plugin for Claude Code lists this as tax-loss harvesting, a use case of the TRES Finance Cost Basis Stack Per Wallet report (`COST_BASIS_STACK_PER_ACCOUNT`). The report shows individual tax lots and includes an Unrealized Gain ($) column, so the preparer looks for lots with negative unrealized gains.

The catalog names five further uses for the same export: FIFO/LIFO verification, impairment testing (ASC 350), fair value reporting (ASU 2023-08), IFRS (IAS 38) and lot-level audit. Columns such as Purchase Date, Cost Basis Method, Impairment ($) and Fair Value ($) appear in it. Its quantities reflect lots rather than the current wallet balance and may differ from the Assets UI.